**Q: One pass over the tasks seems cheaper. Why repeat them for the baseline, and what gets saved with the results?**

A single pass cannot show how much the score moves by chance. The baseline step of Anthropic's single-agent-loop-kit skill therefore runs the unchanged system as the variant `baseline` with two or three reps, meaning repeated runs, per task. Next to the results, Claude keeps a record of how the run was made: the model, the commit, the arguments, and the start and end time. The skill asks for this record because results folders outlive the session that made them.